An Excel projection model with 6 tabs, delivered as an .xlsx file, is one of the building blocks of an equity research initiation report. Before it can be built, a 10-K or access to financials has to be available. The step that produces it is Financial Modeling, Task 2 of the five tasks in the initiating-coverage skill of the anthropics/financial-services GitHub repository.